**Resolution rule for each Claude Tag setting**

`enabled`, `model`, `environment_id` and `guest_policy` share one rule in the Claude Tag API (beta, Claude Enterprise only): the nearest level that sets a value supplies it. The levels run from channel to workspace to the organization's Slack defaults. The remaining two settings differ:

| Setting | Value that applies |
| --- | --- |
| `instructions` | The text of every level, joined |
| `reply_mode` | Only the channel's own value |